For Claude to carry out real-time modeling or command-based operations inside Autodesk Fusion, it needs a link to a live Fusion session through which it can send tool requests. That link is the Fusion MCP server. Users find it in the Claude marketplace as the Autodesk Fusion plugin, whose tagline reads "Create, modify, and inspect CAD geometry in Fusion".